**Okta's `/v1/token` endpoint in Workload Identity Federation**

`{OKTA_ISSUER}/v1/token` issues the token that a workload presents to the Claude API through Workload Identity Federation. With `private_key_jwt` authentication, the workload POSTs four form fields and reads `access_token` from the JSON reply. The `scope` must be one granted in Okta. In this Python example, `build_signed_client_assertion()` is your own function, which builds an RFC 7523 JWT signed with the Okta app's private key.

```python
import os
import httpx2

def fetch_okta_token() -> str:
    response = httpx2.post(
        f"{os.environ['OKTA_ISSUER']}/v1/token",
        data={
            "grant_type": "client_credentials",
            "scope": "anthropic.access",
            "client_assertion_type": "urn:ietf:params:oauth:client-assertion-type:jwt-bearer",
            "client_assertion": build_signed_client_assertion(),
        },
    )
    response.raise_for_status()
    return response.json()["access_token"]
```